**Charges after a linked billing request is interrupted**

Consider a Claude API request billed to a linked customer, in which Claude completes a turn, a web search follows, and the reply is then cut because the organization's credit ran out. The customer is charged for the turn completed before the search. The interrupted reply costs neither you nor the customer anything. These rules apply in Claude Platform linked billing (beta) when a reply is cut by the error `linked_organization_billing_unavailable`.